**The Skills and Events tabs in the MCP Inspector web client**

Skills is the MCP Inspector web client tab for browsing and fetching a server's skills. It appears when the server declares the Skills extension (SEP-2640), in either of the two protocol eras, legacy or modern. Events is the tab for subscribing to the server's event types and watching occurrences arrive. Its condition is narrower: the connection must be modern-era, and the server must declare the Events extension.